When an agent's long answers fail after a self-hosted Claude Managed Agents server starts sending model calls through your own model gateway, look at whether the gateway holds responses back. A gateway that doesn't relay output while it is still arriving puts long replies at risk. The requirement is streaming pass-through: the gateway forwards streamed replies on arrival, and it should be configured that way ahead of the server restart that switches to it.